Update Bundle Plugins, the Claude Tag endpoint at `POST /v1/organizations/claude_tag/bundles/{bundle_id}/plugins` in Anthropic's beta organization API, replaces the Plugins that a Bundle holds. It resolves competing changes by order: when two updates are made to the same Bundle's Plugins, the later update wins.